Priya leads the platform group at a logistics company. Her team has just turned the first of its specialist helper agents into a skill inside the main agent, and four other teams now want to add their own pieces. She worries that the shared agent will slowly get worse.

Anthropic's single-agent-loop-kit repository, a reference implementation that is not maintained, addresses this in Step 5, Upkeep, found at `skill/steps/05-upkeep.md`. Its premise is that a single agent that many teams add to needs a few habits to stay good. Priya should run through the step now, because it is meant for the point after the first fold, which is when a subagent becomes a skill and tools in the main agent. She should run it again whenever the plan is finished or the model changes.